Querying the Activity Feed of the Claude Compliance API is possible even for an organization that is unable to create Compliance Access Keys. The route is a Console Admin API key (`sk-ant-admin01-...`) made at a time when the Compliance API was enabled. A key made while it was not enabled lacks `read:compliance_activities` and gets a 403. This is the situation of a Claude Console organization with no parent organization, which is termed a standalone organization.